**What the SDK expects from `identity_token_provider`**

`identity_token_provider`, the Anthropic Python SDK option for the Workload Identity Federation identity token, is called more than once over a client's life. Whenever the short-lived Anthropic access token nears expiry, the SDK invokes the provider again. The same holds in the other Anthropic SDKs wherever the identity token option takes a token provider. For Okta, write the provider so that every call yields a fresh token from Okta's token endpoint, and do not hold one token indefinitely.